Two token limits appear in Anthropic's Python content moderation examples that call `claude-haiku-4-5-20251001` through the Claude API: 200 in an example that assesses one message, and 2048 in the example that assesses a batch of messages in one prompt. The batched answer lists categories and an explanation for each violation, so it can run longer. The parameter involved is `max_tokens`, and a developer who batches messages might need to raise it. To see how many tokens a model can output at most, consult the "All models" table.

```python
max_tokens=200,   # single-message example
max_tokens=2048,  # batch example
```